Before a construction-bidding startup schedules its setup sprint, a cloud engineer mentions that the company's Google Cloud organization limits sharing to approved domains and wraps projects in a service perimeter. The product manager wants to know whether that affects the plan to serve Claude to contractors with retained data in the startup's own bucket.

It can. The plan relies on Enterprise Frontier Safeguards (EFS) on Claude Models on Google Cloud (Google managed), a beta that Google Cloud calls Preview. Domain-restricted sharing and VPC Service Controls are each able to block EFS setup, and using either one is enough to change the first step: the platform talks to its Anthropic account team before starting. Its Google Cloud account team can help too. The startup uses both controls, so that conversation goes on the calendar ahead of linking any project.